**Q: If we hook Claude Cowork up to iManage, I assume it can only see the matters that the logged-in lawyer could already open. True?**

True. According to Anthropic's Claude for legal adoption roadmap, Claude Cowork connects to iManage, NetDocuments, Box, and more document management systems through MCP (Model Context Protocol) connectors. Those connectors authenticate as the end user, and they respect entitlements at the matter and folder level.

The result is that Cowork only sees what the user already has access to. A lawyer who cannot open a given matter or folder in iManage does not gain a view of it by working through Cowork, because the connector acts under that lawyer's own identity and entitlements.